One of a fund's companies has a working invoice-processing setup. The portfolio operations lead suspects that others could copy it and wants a systematic way to spot such cases.

The `ai-readiness` skill from the private-equity plugin in Anthropic's anthropics/financial-services repository calls this a "replay": running one successful play at multiple companies, which it describes as the highest-leverage move in a portfolio. Claude scans for three kinds. Same sector and same function yields one implementation and two deployments, as with two healthcare services companies doing manual prior-auth. Same tool at a different company flags fast followers of a working setup, which is her case. Shared vendor leverage turns several companies buying the same tool into a pricing conversation. Each replay is listed with a lead company that proves it and follower companies that copy it.